**Unsupported fields in the OpenAI SDK compatibility layer: ignored or rejected**

The OpenAI SDK compatibility layer for the Claude API treats unsupported input in two ways. Most unsupported fields are ignored without an error, and that group includes `reasoning_effort` and the `strict` parameter for function calling. Other input is rejected outright. Audio and file inputs are not supported, so a request with an `input_audio` or `file` content part gets a 400 error.